**Connect** is the button that a member of your organization clicks to begin testing a remaining install of a Claude Enterprise MCP tunnel. The member finds the connector in their connector settings in claude.ai, signs in, and asks Claude to use one of the connector's tools. Repeat until the `mcp-proxy` log of a remaining install shows `request completed` with status `200` or `202`. Do this before stopping the departing install, and skip it only if calls already fail on every install.